A media group has three Claude organizations, one each for its newsroom, its podcast unit and its advertising team. The vendor of its Claude-based transcript editor asks the group to apply to Anthropic, and the platform lead starts planning three applications with three links.

Only one application is needed. When a company applies from a vendor's link for zero data retention or Enterprise Frontier Safeguards (EFS, in beta), it applies once for the whole company in the Verification Portal, which is Anthropic's site for program applications.

Having several Claude organizations adds one decision, and its timing matters: the company chooses which organization applies before anyone opens the link. Because the vendor's link lasts about an hour, the lead settles that question with the three teams first, then requests a fresh link and signs in to the chosen organization.